**1,000 agents per run, and why thread counts can be higher**

Finding more than 1,000 threads under one Claude Managed Agents workflow run (beta) doesn't mean that a limit was bypassed. A failed agent can be run again by the server on a fresh thread, which adds to the thread count. The cap of 1,000 applies to the agents that the workflow, the agent-written program behind the run, starts from the run's beginning to its end. Asking for an agent beyond that cap starts nothing, and the run ends with `thread_limit_error`.